**How to build "super-structured, high-performance prompts" for Claude**

Reaching what Anthropic called "super-structured, high-performance prompts" involves layering techniques. Sample cases go inside `<examples>`, which is multishot prompting. Step-by-step reasoning goes inside `<thinking>` and the final response inside `<answer>`, which is chain of thought. An instruction for the reasoning part can read:

```
Before answering, explain your reasoning step-by-step in <thinking> tags
```

What ties these together is the use of XML tags alongside other prompt engineering methods, advice taken from the Claude documentation behind the July 2, 2024 Claude Cookbook guide on retrieval augmented generation.